**Q: We run a help channel and an HR policy channel. Would letting Claude answer without a tag be worthwhile in either?**

Both are common fits for Claude Tag's untagged replies, meaning answers Claude gives without an @-mention. In a support or feedback channel, Claude reads the channel's knowledge base and answers questions as they come in. Nobody has to wait for a person to tag Claude, and the asker gets a response immediately. A reference or policy channel works much the same way. When someone writes "what's the onboarding process?", Claude answers because it reads the policy doc, and again no tag is needed.